A plan like "Let's use CRISPR in my organism" is not dismissed by Anthropic's Bio-Research plugin, but it is flagged for crowding and incrementalism. The deciding conditions are whether a field truly needs the capability, in which case the plan works, or whether the tool is widely applied already, in which case it fails. Claude is told to help the user judge honestly if new biological questions would open up or existing observations would only be extended. The plugin's scientific-problem-selection skill calls this trap "Applying Existing Tool to New System."